**Owner-provisioned skills: default state**

Owner-provisioned skills are skills that an organization owner distributes to everyone through Organization settings > Plugins & skills on a Claude Team or Enterprise plan. They are enabled by default for all users. Each user can still toggle an individual skill off, so the organization gets consistent, approved workflows while people keep room to customize their own experience.